**User-added marketplace plugins in Code sessions (Claude Desktop v20.12914.0)**

Plugins from marketplaces that users add in the Claude tab reached Code sessions on the same computer in Claude Desktop v20.12914.0 (2026-12-31), for third-party (3P) deployments. The change included marketplaces added before the update. As a result, the plugins' hooks and programs ran in Code sessions too, although some plugins stayed in the Claude tab alone. Administrators who wanted to keep all of them out could limit marketplaces in Claude Code's managed settings.